**What happens if I leave out `time_bucket_width` on Anthropic's usage or cost analytics endpoints? Is a width picked for me?**

None is picked, because the parameter has no default. In the beta Usage and Cost Analytics API (`/v1/organizations/analytics/usage` and `/v1/organizations/analytics/cost`), leaving it out gives you totals with no time slicing: every combination of your `group_by[]` values becomes one row that covers the full requested range.

```
GET /v1/organizations/analytics/cost?starting_at=<start>&ending_at=<end>&group_by[]=api_key_id
```

This request yields one row per API key for the whole period. Rows are ranked by `order_by`, with the largest at the top, which suits a "top consumers" list. When you want per-minute, per-hour or per-day rows, you must set `time_bucket_width` explicitly to `1m`, `1h` or `1d`.